**The `bedrock` Cargo feature and `bedrock_mantle::ClientBuilder` (Rust)**

The `bedrock` feature of the `anthropic` crate enables Amazon Bedrock support in the Claude API Rust SDK. Once it is added, `anthropic::platforms::bedrock_mantle::ClientBuilder` can build a client: `from_env()` finds the default AWS credentials, `region()` sets the region and `build()` finishes it. Models offered only on `bedrock-runtime`, such as Claude Opus 5.6, need the `bedrock` module instead.

```bash
cargo add anthropic --features bedrock
```

```rust
let client = anthropic::platforms::bedrock_mantle::ClientBuilder::from_env()
    .region("us-east-1")
    .build()?;
```